**Does Slint AI Plugins fit your task? A decision guide**

Slint AI Plugins is available through the Claude marketplace. These questions match a task against what its listing states.

*Is the project a Slint GUI application?* The listing claims that the plugin improves Claude's ability to build, debug and work with Slint GUI (graphical user interface) applications. A project of that kind falls within the stated purpose.

*Does the task touch `.slint` code?* The plugin includes a component called `slint`, meant for four kinds of work on `.slint` UI code: writing, editing, debugging and reviewing. Drafting new interface code and reviewing a colleague's existing code both qualify.

*Does the interface need to be connected to another language?* The same component is meant for wiring `.slint` code to Rust, C++, JS or Python. Those four are the languages named.

*Is the question about a covered topic?* The `slint` component's entry names the Slint language, layout, compile-time gotchas (pitfalls met at compilation), interop (working across languages), and an MCP server. A layout problem or a compile-time surprise sits inside that list.

*Does it matter who published the plugin?* The developer tier shown is Verified. In the Claude marketplace, that tier means Anthropic has verified the identity of the developer.

*Where is it filed?* The listing appears under the Engineering and Code categories.